A platform engineer is preparing a Linux build machine for a new colleague, who will work on it through SSH sessions in Claude Desktop. The machine needs both a proxy and the company's CA certificate, and the engineer wants to know exactly what to write and where.

Both values go in the `env` block of `~/.claude/settings.json` on the Linux remote machine. `HTTPS_PROXY` holds the proxy's URL, and `NODE_EXTRA_CA_CERTS` holds the path of the CA certificate file:

```json
{
  "env": {
    "HTTPS_PROXY": "http://proxy.example.com:8080",
    "NODE_EXTRA_CA_CERTS": "/etc/ssl/certs/example-ca.pem"
  }
}
```

The engineer swaps in the real address and path and preserves any keys already in the file. This location matters because a Desktop SSH session can start without variables set in files such as `/etc/profile` or `~/.bash_profile`.